The `model` argument of the Anthropic Terraform provider's `anthropic_beta_bedrock_agent` resource expects an inference profile ID, and Amazon Bedrock refuses three other forms with a 400 error. The first is a Claude model name such as `claude-sonnet-5-5`. The second is an ID that lacks a geography prefix, such as `anthropic.claude-sonnet-5-5`. The third is an inference profile ARN. An accepted value looks like this:

```terraform
model = { id = "us.anthropic.claude-sonnet-5-5" }
```